**Which destinations to open for a self-hosted agent**

When writing egress rules for a container that hosts agents, list two kinds of destination. One kind is every MCP (Model Context Protocol) server and external tool endpoint that the agents call, if they use any. The other is the model endpoint, which the Claude Agent SDK contacts over HTTPS. For deployments on Amazon Bedrock or Google Cloud's Agent Platform, the model endpoint is the provider's regional one. Otherwise, the name to allow is `api.anthropic.com`.